Kilo by Anaconda combines several activities in a single app, according to its listing on the Claude marketplace. Under the heading "Code, analyze, and build with AI," the listing says users can write code with an agent, run notebooks and manage conda environments there. It adds that the product gives access to 19,000 vetted packages.